**Non-developer wants to see how much Claude gets used**

*Our operations lead keeps asking me for Claude Enterprise adoption numbers. Do I have to build her something on the API? She also asked whether it lists each action a person took.*

You can skip the build. The Analytics dashboard in claude.ai (https://claude.ai/analytics/activity) shows engagement and adoption data directly in the product, while the Claude Enterprise Analytics API is for pulling such data programmatically. Her second question falls under a different API. Individual user actions, raw activity events, and conversation content are governance and auditing use cases, and the Compliance API is the one to use for those, not either of the two analytics APIs.